**Worked example: getting text out of a scanned PDF and opening a locked one**

Suppose two files resist ordinary reading: one is a scan and the other is password-protected. The PDF skill of the research-agent demo, in Anthropic's anthropics/claude-agent-sdk-demos repository, has Python code for both cases in its advanced reference, `REFERENCE.md`.

For the scan, the reference's fallback is OCR (optical character recognition, which reads text from images). It combines the libraries `pdf2image` and `pytesseract` in one function:

```python
import pytesseract
from pdf2image import convert_from_path

def extract_text_with_ocr(pdf_path):
    images = convert_from_path(pdf_path)
    text = ""
    for i, image in enumerate(images):
        text += pytesseract.image_to_string(image)
    return text
```

First, `convert_from_path(pdf_path)` turns the PDF into images. The variable `text` starts as an empty string. The loop then hands every image to `pytesseract.image_to_string(image)` and appends what comes back. The caller receives a single string holding all the results in order, with no separator added by the function.

The locked file calls for pypdf instead:

```python
from pypdf import PdfReader

try:
    reader = PdfReader("encrypted.pdf")
    if reader.is_encrypted:
        reader.decrypt("password")
except Exception as e:
    print(f"Failed to decrypt: {e}")
```

Here `PdfReader` loads `encrypted.pdf`, and `reader.decrypt("password")` runs only if `reader.is_encrypted` is true. Because the loading line is also inside the `try` block, an exception raised while opening the file is caught as well, and the code prints "Failed to decrypt:" followed by the error. The OCR function, by contrast, has no exception handling of its own.